**I'm building an internal dashboard that groups Claude Managed Agents sessions by agent. Will sessions created with overrides come back under some new agent ID?**

They keep the original one. When you create a session in Claude Managed Agents (beta) with an `agent_with_overrides` object, the response's `agent` object serves two purposes. Its `id` and `version` name the base agent and version that the overrides were applied to, so you can trace the session to its origin and group on those values. Its configuration fields show what the session really runs with once the overrides have been applied.

A session that swapped models therefore reports the new model in `session.agent.model.id` (Python SDK), while its `id` and `version` match those of an unmodified session on the same agent version.